**Finding the file after a run**

A developer is writing the step that gathers deliverables once an automated earnings review finishes. He needs a predictable place to look and a way to learn the workbook's filename.

The output contract of the xlsx-author skill, part of the earnings-reviewer plugin in Anthropic's financial-services repository, gives Claude three instructions for headless runs, those with no Office app open. The workbook is written to `./out/<name>.xlsx`. The `./out/` directory is created if it is missing. The relative path is returned in Claude's final message, so that the orchestration layer, the system coordinating the run, can collect the file. The skill's example saves like this:

```python
wb.save("./out/model.xlsx")
```

His collection step can read the path, here `./out/model.xlsx`, from the agent's last message.